# How to scaffold an MCP server with Claude Code and connect it over HTTP

MCP, the Model Context Protocol, is the open source standard through which Claude Code reaches external tools and data sources. When your own API has no MCP server yet, Claude can scaffold one with the official `mcp-server-dev` plugin. Steps 1 and 2 are for a terminal; the VS Code extension and the desktop app have their own plugin installation instructions.

## Step 1: Install the plugin

Run `claude`, then paste this command at the Claude Code prompt:

```
/plugin install mcp-server-dev@claude-plugins-official
```

Select **Install for you (user scope)** in the panel to install it for every project of yours. Installation has finished once `Plugin is now active.` appears.

## Step 2: Run the build skill

Still at the Claude Code prompt, enter:

```
/mcp-server-dev:build-mcp-server
```

Answer Claude's questions about your use case. The result is a scaffold for either a local stdio server or a remote HTTP server.

## Step 3: Connect a remote server

If you built a remote HTTP server and it is reachable at a URL, register it from your shell. HTTP is the recommended option for remote MCP servers and the transport with the widest support among cloud-based services.

```bash
claude mcp add --transport http <name> <url>
```

A server that expects a Bearer token receives it through the `--header` option:

```bash
claude mcp add --transport http secure-api https://api.example.com/mcp \
  --header "Authorization: Bearer your-token"
```

Replace `secure-api`, the URL, and `your-token` with your own values.